Multiple Google accounts signed in to one browser are the usual reason that Claude for Google Workspace, the beta sidebar for Google Docs, Sheets, and Slides, can't read or change a file, or that every action fails. Open the file in a browser window signed in to only one Google account, such as a separate Chrome profile. Then reopen Claude from the Extensions menu.